**Once enforce-voice has my guidelines, does Claude go straight to drafting?**

Not immediately. After the guidelines are loaded, the `/brand-voice:enforce-voice` command in Tribe AI's Brand Voice plugin for Claude Cowork has Claude follow the instructions of the brand-voice-enforcement skill, and the first of those steps is analysis. Claude examines the content request for four things: its type, its audience, its key messages and its requirements. Generating the content comes two steps later, after Claude has applied the brand's voice constants and adjusted the tone to the context.